Validation of a critical fix to the Model Context Protocol (MCP) specification, a change made after hard freeze (1 month before release), has two parts: maintainers of the affected implementations review the change, and the relevant regression and conformance checks are run. If the change alters observable protocol behavior, the conformance tests are updated. After approval and validation, the pull request is merged. The primary release manager then records the vote, decision, and validation results, notifies the affected SDK maintainers, and updates the readiness summary and release notes.